Initial coding is the second step of thematic analysis in the synthesize-research skill from Anthropic's product-management plugin. It means going through the data systematically and tagging each observation, quote or data point with descriptive codes. The skill advises: "Be generous with codes — it is easier to merge than to split later." In the next step, theme development, related codes are grouped into candidate themes, where a theme captures something important about the data in relation to the research question.